An internal developer portal has an admin page for correcting its coding agent's saved conventions. An admin opens a note, edits for a few minutes and saves, wiping out a change that a running agent session made in the meantime.

Claude Managed Agents memory stores (beta), which keep agent notes called memories across sessions, handle this with optimistic concurrency: the write carries a condition describing the state the writer last saw. Pass a `content_sha256` precondition holding the content hash from the memory as it was read. In the Python SDK, `mem` is that earlier read and `store` is its store:

```python
client.beta.memory_stores.memories.update(
    memory_id=mem.id,
    memory_store_id=store.id,
    content="CORRECTED: Always use 2-space indentation.",
    precondition={"type": "content_sha256", "content_sha256": mem.content_sha256},
)
```

If the stored text has changed since the admin loaded it, the hashes differ and the save is not applied, so the session's write survives.